Two tools, `send` and `check_status`, make up the full tool list of a Claude Marketplace listing for messaging through Infobip. That listing covers four channels, SMS, RCS, MMS, and Viber, and says it is built for straightforward notifications and alerts such as order confirmations and delivery updates. Both `check_status` and `send` belong to Infobip Message.